Some customers of a building supply yard still want their order confirmations by fax. Dana, the yard's only programmer, plans to upload a document to Zoom Phone and then send it, and she is checking whether those two calls need two permissions.

One scope covers both. A scope is the OAuth permission string listed for an API endpoint, and the granular OAuth scopes reference in the Zoom plugin for Claude gives "Send fax" and "Upload fax file" exactly the same set:

```
phone:write:send_fax
phone:write:send_fax:admin
phone:write:send_fax:master
```

No separate upload scope appears in the Fax group, so Dana does not have to hunt for one. The resource name stays `send_fax` even for the upload endpoint. The three forms are the version with no suffix, the `:admin` version and the `:master` version.